**Q: How do I build something that runs inside a Zoom meeting, instead of putting the meeting inside my product?**

That is a Zoom App, and the `zoom-general` skill of the partner-built Zoom plugin in anthropics/knowledge-work-plugins indexes three guides for it. Begin with "In-Meeting Apps" (`use-cases/in-meeting-apps.md`), about building Zoom Apps that run directly inside meeting and webinar contexts. For custom in-meeting visuals, "Immersive Experiences" uses the Zoom Apps Layers APIs. When participants need to work with the same data, "Collaborative Apps" covers shared in-meeting app state and interactions. The skill pairs all three use cases with the `zoom-apps-sdk` skill, and adds `zoom-oauth` for "In-Meeting Apps".